A procurement analyst at a university hospital is checking whether the organization qualifies for a managed AI app on its Apple devices before he passes the request to IT. He needs to know which subscription it takes and whether anything else must already be in place.

Claude for Intune, the Claude app for iPhones and iPads managed with Microsoft Intune, is available on Enterprise plans, and those plans must have SSO (single sign-on) set up for Claude. Both conditions apply. The SSO requirement matches how the app is used, since employees sign in with Microsoft and their company's SSO. He should confirm the plan type and confirm that SSO for Claude is configured before the organization asks its account team or Claude support to enable Microsoft sign-in.